**Primary Owner email (optional)** can be left blank when a tenant administrator adds an organization in Claude for Government. In that case the tenant administrator manages the new organization, a workspace within the tenant, themselves. The role can be filled later: once people have joined, the administrator can make one of them Primary Owner on the organization's **Users** page.